**Q: `claude mcp login` finds my local browser, but I want the copy-and-paste URL prompt. Can I force it?**

Yes, pass `--no-browser`. In Claude Code, `claude mcp login <name>` runs the OAuth flow of a configured MCP (Model Context Protocol) server from your shell, and it switches to printing the authorization URL when it detects that no local browser is available. The flag forces that URL prompt even when a local browser is detected:

```bash
claude mcp login sentry --no-browser
```

Open the printed authorization URL yourself, log in, and paste the full redirect URL from the browser's address bar back at the prompt. The paste step needs an interactive terminal.